Ten minutes after restricting the first Microsoft tag for her publishing house, Aiko walks past an editor whose Claude pane in Word is still reading a tagged manuscript. The editor has had the pane open since morning.

This is expected with sensitivity label blocking, the Enterprise plan feature that stops Claude for Excel, PowerPoint, Word, and Outlook from reading content with chosen Microsoft Purview sensitivity labels. An add-in that was open before the organization blocked its first label does not check labels until it is reopened. The editor needs to reopen Claude for Word.

Later changes to the blocked-label list follow a different routine. When Aiko adds or removes a label next month, members should wait 15 minutes, then reload the add-in and reopen the document if they have it open. Blocking applies to members signed in with an account in the Claude organization.